**Installing Claude Desktop on Linux without adding Anthropic's repository**

To get the Claude desktop app (beta on Linux) from its `.deb` while leaving Anthropic's apt repository unregistered, one file has to exist before the install. The cost of this choice is manual upkeep: apt will no longer supply new versions, so each update requires downloading the `.deb` again and reinstalling it, unless the repository is registered at a later point. The file is `/etc/default/claude-desktop`, and the line it needs is `CLAUDE_DESKTOP_ADD_REPO="false"`.